**Q: I'm new to the Zoom plugin for Claude and I need numbers on how much my company uses Zoom. Does the plugin have anything on that, or is it only about building meeting apps?**

It covers this. The partner-built Zoom plugin in Anthropic's `knowledge-work-plugins` GitHub repository has a use case titled "Usage Reporting & Analytics", filed under its general skill at `partner-built/zoom-plugin/skills/general/use-cases/usage-reporting-analytics.md`. That guide explains how to call Zoom's reporting APIs to track meeting usage and participant statistics, and how to generate analytics for billing, compliance or business intelligence. Its one-line summary is "Get meeting statistics, usage reports, and billing data from Zoom." Under skills needed, it names `zoom-rest-api` as the primary skill.